A user's own IAM policy is where access to transcripts and review files in an Enterprise Frontier Safeguards (EFS) S3 bucket is granted; the CloudFormation stack stays unchanged. Reading takes `s3:GetObject` under `transcripts/` and the review folders, `s3:ListBucket` limited to them by an `s3:prefix` condition, and `kms:Decrypt` on the key. Earlier versions add `s3:GetObjectVersion` and `s3:ListBucketVersions` under the same limits. Writing responses adds `s3:PutObject` on `review-responses/*` plus `kms:GenerateDataKey`, using the bucket's default encryption, as Anthropic cannot read a response under another KMS key. Grant no S3 rights on other folders, because the key also encrypts retained data.